**OAuth 2.0 client credentials on the self-hosted Agent Proxy**

An OAuth 2.0 client credentials secret reference points to a secrets file entry whose stored value is the client secret. The entry's `allowed_hosts` list, which decides where Claude Code's self-hosted Agent Proxy may send the secret, must include both the token URL's host and every host the credential is used for. If either is missing, the proxy refuses the request. This rule covers a client secret and any private key, including a JWT bearer key.

```yaml
example-oauth-client:
  material: file:/etc/agent-proxy/secrets/example-oauth-client
  allowed_hosts: [auth.example.com, api.example.com]
```